The `text()` method on a Claude response in the Anthropic Rust SDK lets the Rust quickstart print the answer in a single statement, with no loop. The Claude API quickstarts for Java, PHP and Ruby work differently. Each of them iterates over the content blocks, the pieces that make up the response, and prints only those that are text blocks.

```rust
let message = client.messages().create(params).await?;
println!("{}", message.text());
```

The Ruby quickstart, for comparison:

```ruby
message.content.each do |block|
  puts block.text if block.is_a?(Anthropic::Models::TextBlock)
end
```